**Q: First time building a Python MCP client that talks to Claude. What are the security basics I should know?**

Three practices are recommended for a Python client for the Model Context Protocol (MCP). Store API keys securely in a `.env` file, validate the responses that servers send, and be cautious with tool permissions.

For the key, the MCP tutorial's Python client puts `ANTHROPIC_API_KEY` in `.env` and adds that file to `.gitignore`:

```bash
echo "ANTHROPIC_API_KEY=your-api-key-goes-here" > .env
echo ".env" >> .gitignore
```

The client reads the file at startup with `load_dotenv()` from the `python-dotenv` package, so the key doesn't have to appear in `client.py`.